A user's `email_address`, `name` and `user_id` appear twice in the example Get Connector response of the Claude API, in `"type": "user_actor"` objects under `created_by` and `updated_by`. Directory details (`id`, `description`, `directory_url`, `name`, `url`) are grouped in the `directory_connector` object:

```json
"directory_connector": {
  "id": "id",
  "description": "description",
  "directory_url": "directory_url",
  "name": "name",
  "type": "directory_connector",
  "url": "url"
}
```

This endpoint is a beta feature of the Connectors API for Claude Enterprise only; organizations with HIPAA readiness enabled and Claude Platform (Claude Console) organizations have no access.